**Restricting the GitHub tools that Claude Desktop exposes**

To keep Claude from writing to GitHub through the local connector in Claude Desktop on third-party inference, start the bundled server so that write tools are never registered; `readOnly` set to `true` does this. To choose which groups of github-mcp-server tools are enabled, rather than accept the bundled server's default set, list them with commas in `toolsets`. To lock approval for individual tools, as with other managed servers, use `toolPolicy`. This entry picks tool groups and blocks writes:

```json
{"name": "GitHub", "server": "github", "clientId": "OAUTH_APP_CLIENT_ID", "toolsets": "context,repos,issues,pull_requests", "readOnly": true}
```